A media company's platform engineer, Yuki, uses Claude on Google Cloud (Anthropic managed). She has an updated subtitle-style skill ready to publish, but she is unsure where her project and workspace belong in the request and what to send as a credential.

For the Create Skill Version call on Google Cloud (Anthropic managed), the project and workspace are both part of the URL, and the bearer token comes from `gcloud`:

```bash
curl https://claude.googleapis.com/v1/projects/$ANTHROPIC_GOOGLE_CLOUD_PROJECT/locations/global/workspaces/$ANTHROPIC_GOOGLE_CLOUD_WORKSPACE_ID/invoke/v1/skills/$SKILL_ID/versions \
    -H 'Content-Type: multipart/form-data' \
    -H 'anthropic-version: 2026-10-21' \
    -H "Authorization: Bearer $(gcloud auth application-default print-access-token)" \
    -F 'files[]=@/path/to/file'
```

The location segment is `global`, and the skill path `/v1/skills/$SKILL_ID/versions` follows `invoke`. Yuki uploads her files through `files[]` as form data. They must come from one top-level directory containing a SKILL.md file at its root.